**Q: A colleague told me Access Transparency on Claude Platform is a complete log of Anthropic's access to everything in our organization. Is that right?**

Only partly. Access Transparency gives you a record each time someone at Anthropic views your data, and that record is an `anthropic_access` event. For example, when an approved reviewer views your data as part of Anthropic Human Review, the review of what automated safety monitoring finds, you get an event if Access Transparency covers that access.

The coverage condition is where your colleague's description goes wrong. Access Transparency does not extend to every piece of data in your organization, so treat `anthropic_access` events as a record of covered access only.